**One agent definition under several providers**

The same agent definition can run against the Claude API today and Microsoft Foundry tomorrow, as long as both serve its model. Check feature support ahead of such a choice, because certain tools and agent settings depend on the provider. Also expect that a model newer than the server's release might need an entry in the server's settings. The portability comes from how self-hosted Claude Managed Agents names models: agents use Claude API IDs such as `claude-opus-5-6`, and the server translates them.